**Q: My agent needs a few libraries. When do I really have to turn on `allow_package_managers`?**

Only when the environment's `packages` setting lists packages. In Claude Managed Agents (beta), a `limited` cloud environment with packages listed there requires `allow_package_managers` to be `true`. In every other case, keep it `false`.

An agent that installs packages while it runs has a narrower option: leave the setting off and add just the registry hosts it needs to `allowed_hosts`, the environment's list of reachable hosts. That avoids opening the whole set of package manager hosts, which includes all of `github.com`, `gitlab.com`, and `bitbucket.org`, where anyone can publish content and sandbox code can upload files.